**Is one string per message enough to collect Managed Agents preview text, or do I need something fancier?**

Key it a little more finely. For live previews in Claude Managed Agents, keep a scratch buffer addressed by `(event_id, index)`. An `event_start` creates an empty entry for the announced `id`, and each `event_delta` appends `delta.content.text` at `delta.index`. In Python, on parsed JSON:

```python
previews = {}

def accumulate(event):
    if event["type"] == "event_start":
        previews[event["event"]["id"]] = {}
    elif event["type"] == "event_delta":
        parts = previews[event["event_id"]]
        i = event["delta"]["index"]
        parts[i] = parts.get(i, "") + event["delta"]["content"]["text"]
```

Render the running text after each append. The buffer is never final: deltas may be shed under load, so throw it away once the buffered `agent.message` with that `id` arrives. Keep one buffer per connection.